`is_error: true` is set on more than one result when an action from the Claude API's browser toolset (`browser_toolset_20260801`) fails mid-turn. The failed call gets it together with a description of the failure. Execution stops at that point, and none of the remaining actions in the turn are run. Each remaining call still gets a `tool_result` with `is_error: true`, and its text must be exactly:

```text
Not executed: an earlier action in this turn failed.
```